To save tokens, a car repair advice chatbot shortens the driver's older messages before resending the conversation. The trick worked on Claude Opus 5.5. In a trial on Claude Opus 5.6, follow-up questions come back with a 400 error reading "bound to a different conversation".

The shortening is the trigger. The bot sends back thinking blocks, the parts of earlier responses that carry the model's reasoning. Whenever one is returned, the API checks that the system prompt, tools, and messages preceding it are unchanged. A Messages API request to Claude Opus 5.6 that fails this check gets the error by default, although the same request might succeed on Claude Opus 5.5.

For this bot, the fix is to resend earlier messages exactly as they were first sent. Any team planning the switch should check beforehand whether its code edits earlier turns.